**Personal keys and service account keys in the Claude Console**

Anthropic announced in its changelog that users of the Claude Console can create two kinds of API keys that are tied to an account. One is the personal key and the other is the service account key. The change applies to API accounts.

What defines each kind is the identity behind it. A personal key acts as the user who created it. A service account key acts as a service account. In both cases the key holds the same permissions as the account it stands for, so the question of what such a key is permitted to do is answered by looking at that user or that service account.

The link to an account also sets how long a key keeps working, and each kind has its own ending condition. When a user leaves the organization, that user's personal key stops working. When a service account is archived, its service account key stops working.

A further result concerns admins. Since every personal key and service account key acts as one specific user or service account, admins can track usage per account. Anthropic's changelog entry puts identity, permissions, lifespan and tracking into one sentence about the keys: "They act as you or as a service account, with the same permissions, and stop working when you leave the organization or the service account is archived, so admins can track usage per account."